Does summarizing a conversation on the server hand an agent its tokens back? For work done in the current turn, no: whatever the turn consumed before the compaction is still charged to it. Pre-turn tokens are excluded, including when a compaction at the turn's start condenses them. At present this exclusion covers only the budget carried across a server-side compaction, so history from previous turns that stays in the context is still counted. These rules govern task budgets, a Claude API beta with the header `task-budgets-2026-03-13`.